**Briefing: the Amazon Ads by Markifact plugin**

Amazon Ads by Markifact is a plugin listed in the Claude marketplace. Its stated purpose is to let users create, manage and report on Amazon Ads in Claude. The listing attributes the work to a component that it calls Markifact's Amazon Ads MCP, and the capabilities below are the ones that the listing claims for it.

**Creating.** The Amazon Ads MCP builds three kinds of campaign: Sponsored Products, Sponsored Brands and Sponsored Display.

**Managing.** Four things are named as what it manages, namely budgets, bids, keywords and targets.

**Reporting.** Two kinds of report are named as ones that it runs: ACoS reports and search term reports.

**Approval.** The listing attaches one condition to the plugin's changes, in these words: "Every change waits for your approval." The user who works with Amazon Ads through the plugin is the one who gives that approval, and the wording covers every change, with no exception stated for small ones. An adjustment to a single bid or keyword is therefore held for the user in the same way as a change to a budget.

The three verbs in the plugin's description (create, manage and report) line up with these groups of capabilities. Creating corresponds to the three campaign types, managing corresponds to budgets, bids, keywords and targets, and reporting corresponds to the ACoS and search term reports.